A rendered page or region of a scanned PDF is a raster image, and it should not be mistaken for recognized text. That distinction matters when using PDF Tools, because the Claude marketplace listing says the plugin's local runtime comes without bundled OCR, meaning text recognition, at present. An optional local OCR feature remains planned for PDF Tools and has not shipped.